**While debugging, I want my Ruby client to fail on the first error from Claude. Later I'll want extra attempts on a single call. Is that the same setting?**

It is the same option, `max_retries`, set in two places. In the Anthropic Ruby SDK, passing it to `Anthropic::Client.new` sets the default for all requests, and `0` turns retries off (the default is 2). Passing it inside `request_options` on one call configures that request only.

```ruby
# No retries by default
anthropic = Anthropic::Client.new(max_retries: 0)

# This call may retry up to 5 times
anthropic.messages.create(
  max_tokens: 1024,
  messages: [{role: "user", content: "Summarize today's build log"}],
  model: :"claude-opus-5-6",
  request_options: {max_retries: 5}
)
```

Other calls made with this client keep the client's value of 0.